**A teammate keeps saying our debugging bot "needs thinking." Is that a real Claude feature or just a figure of speech?**

It's a real feature of Claude Platform. Thinking gives Claude a working stage before the reply, comparable to a person scribbling on scratch paper before committing to an answer. You don't have to guess the right amount up front: on supported models such as `claude-opus-5-6`, Claude judges how much thinking each request needs, and it keeps that work separate from the answer itself.

Your teammate picked a good candidate. The tasks that benefit most from thinking are those made of several steps, and debugging is one of them, along with analysis and agent work.